Lena develops a chat application that shortens long conversations by summarizing older messages. A tester built a large order early in a chat, and after the summary ran, the order's identifier was gone from the conversation although the order still existed on the server.

That identifier is a state handle. Under SEP-2567 (created 2026-03-11, status Final), Model Context Protocol (MCP) servers keep cross-call state by returning such an identifier from a creation tool, and a client sees it as an ordinary string in a tool result, for example `bsk_a1b2c3`. The client's main responsibility is ensuring that the string survives context compaction, which is the summarizing step in Lena's app. If the handle falls in the discarded portion, the state is orphaned. Clients that track tool-call results across compaction boundaries already handle this, so Lena should carry those results through her summarization step.